The Claude for higher education collection on Claude Academy names four audiences. Three are academic roles: faculty, students, and researchers. The fourth is the teams responsible for bringing Claude to their institution. For these groups, the collection offers courses, guides, and workflows, and its goal is AI fluency across the whole campus.